**Q: Am I right that a hookify rule only warns unless I set it to block?**

Yes. In the hookify plugin, a rule's `action` field has two values, and `warn` is the default. With `warn`, the rule shows its message but allows the operation to go ahead. With `block`, the rule prevents the operation or stops the session.

To get the stricter behavior, set it in the rule file's frontmatter:

```
action: block
```

If you create the rule through the `/hookify` command, it tells Claude to ask you about each selected behavior. The option "Just warn" corresponds to `warn`, and "Block operation" corresponds to `block`.